**How do I show a single headline number on a Claude for Manufacturing page?**

Use a stat tile. The plugin's artifact style guide defines it as the one number that matters, shown large, with a plain line beneath it. It has three parts: `.stat-figure`, `.stat-label` and `.stat-context`.

```html
<div class="stat-tile">
  <div class="stat-figure">412 / 447</div>
  <div class="stat-label">Work orders joined</div>
  <p class="stat-context">35 unmatched, all inside a known export window gap.</p>
</div>
```

The `.stat-figure` element is set in `--font-mono` at `--text-3xl` with `tabular-nums`. Don't skip the context line. According to the guide, that line is what makes the tile useful, because a number alone is not an answer.